**Is there a cheat sheet from HTTP status to cause for failed Claude API span exports? I got a 413 and don't know which bucket it's in.**

A 413 falls under "another 4xx": your endpoint refused the request, for example because of its size or format. These are the likely causes for HTTP errors in Claude API OpenTelemetry deliveries:

| Status | Likely cause |
| --- | --- |
| 401 or 403 | A wrong authentication header |
| 404 | A wrong path in the **OTLP endpoint URL** or the **Traces endpoint URL** |
| 408, 429, or 5xx | The endpoint was overloaded, limited the request rate, or had an error |
| Another 4xx | The endpoint refused the request |

Among these, the API retries a delivery later, a limited number of times, only after 408, 429, or 5xx.